**The rubric describes what good output looks like, so shouldn't my Claude agent get to see it during the eval?**

Not the one used for grading. An eval's ground truth, meaning reference answers, rubrics and expected outputs, belongs in the grader only and must be unreachable from the context of the model under test. That rules out four routes: the model's system prompt, a tool result it can read, a file that its code-execution or bash tool can open, and a fixture that its container mounts. The isolation has to be structural. Leaving the rubric within reach and adding "don't look at the answers" to a prompt is not a defense.